Once a `code_execution` call has consumed a web search or web fetch result and completed within the same turn, a Claude Messages API response still returns that result's complete content by default. To remove the nested `server_tool_use` and result block pair altogether, set `response_inclusion` to `"excluded"` instead of the default `"full"` on `web_search_20260318` or `web_fetch_20260318`. The exclusion never touches direct calls or `code_execution` calls that paused before finishing. Their results come back whole regardless, which lets the client return them on the next turn.

```json
{
  "type": "web_fetch_20260318",
  "name": "web_fetch",
  "response_inclusion": "excluded"
}
```